Astronomer Data Agents is a plugin listed in the Claude plugin marketplace, at claude.com/marketplace/plugins/astronomer-data-agents. Its listing describes it as "a comprehensive data engineering toolkit for Apache Airflow and Astronomer." The short summary at the top of the listing names the jobs it covers: authoring DAGs (Airflow's pipeline definitions), debugging failures, tracing lineage, profiling tables, migrating from Airflow 2 to 3, and managing deployments.